**Q: I started tagging Claude in Slack last week and now I have a dozen threads I keep reopening to see if they're finished. What am I doing wrong?**

Most likely your tasks have no definition of done. In Claude Tag, which is Claude working in Slack, each task runs in its own thread, and a thread closes when someone can confirm the work is complete. Without a stated end condition, Claude can't declare the thread finished and you can't stop checking it.

The costs are uneven. Starting a thread takes one sentence, while closing it takes your attention, because you read the output, decide whether it's right and reply. Write an end condition into every task, such as "Done when CI is green" or "Draft the status memo and post it here for approval."